**Q: Before I write my own guardrails around a Claude Managed Agents agent, what protections are built in?**

Claude Managed Agents has six native safety rails, as listed in `cma-primitives.md` in the anthropics/launch-your-agent repository:

- `always_ask` permission policies
- a `limited` networking allowlist
- `read_only` memory
- the `max_iterations` bound on an outcome, which defaults to 3 and has a maximum of 20
- a per-session `budget`, which is a hard cap on one session's list cost, with its amount given in cents ("500" is $5)
- a workspace spend limit

That file holds the design notes for the launch-your-agent skill. The notes call these rails first-class and recommend using them instead of hand-rolled guardrails.